A scheduling assistant built on the Claude API needs the current time, and its system prompt also carries a leftover debugging ID and a list built from a Python `set`. All three break prompt caching, and each calls for a different remedy. The ID serves no purpose, so it is deleted. The list is needed but can be rendered deterministically. The time is needed and keeps changing, so it moves to a spot the cached prefix doesn't cover, which is after the last `cache_control` breakpoint.